`@anthropic-ai/sdk/helpers/beta/environments` is the TypeScript SDK module that provides `EnvironmentWorker`, the helper that polls for work and executes tools in a self-hosted Claude Managed Agents environment. The client authenticates with the environment key passed as `authToken`. Calling `.run()` starts an always-on loop, and aborting the `signal` ends it, which the code below ties to SIGTERM and SIGINT.

```typescript
import Anthropic from "@anthropic-ai/sdk";
import { EnvironmentWorker } from "@anthropic-ai/sdk/helpers/beta/environments";

const environmentKey = process.env.ANTHROPIC_ENVIRONMENT_KEY!;
const environmentId = process.env.ANTHROPIC_ENVIRONMENT_ID!;
const client = new Anthropic({ authToken: environmentKey });
const ctrl = new AbortController();
process.once("SIGTERM", () => ctrl.abort());
process.once("SIGINT", () => ctrl.abort());

await new EnvironmentWorker({
  client,
  environmentId,
  environmentKey,
  workdir: "/workspace",
  signal: ctrl.signal
}).run();
```